**Q: I ran `ant apply` on my laptop. How does a coworker's run, or our pipeline, know to update my agent and not make a second one?**

Through the lockfile. `ant apply`, added in `ant` CLI 1.30.0 on September 3, 2026, creates and updates agents, environments, skills, memory stores, and deployments from files in your repository, and it writes a file named `claude-lock.json`. Commit that file:

```bash
git add claude-lock.json
git commit -m "Add Claude lockfile"
```

With the lockfile in the repository, later runs update the same resources instead of creating new ones, whether they happen on a developer's machine or in CI. Push the commit before anyone else runs the command, so their checkout includes the file.